**Custom control or convenience: picking a way to handle Claude's tool calls**

The deciding question for a Claude API integration with tools is whether you need custom control over tool execution. If yes, your own code parses the `tool_use` blocks that Claude produces, runs each tool, and reports outcomes and errors in `tool_result` blocks. If not, both jobs, running the tools and sending back what they produced, can be left to a ready-made SDK component: the tool runner.